Someone who is shut out of using Claude in Slack channels by an Owner's restriction can't get around it by sending Claude a direct message. Claude Tag applies the same limit to DMs that it applies to channels. The control responsible has a different name on each plan: Enterprise Owners see **Restrict to roles with Claude Tag access**, while Team Owners see **Restrict to your organization**, whose limit doesn't extend to Slack Connect channels.